A Go project is matched with gopls-lsp, a Python project with pyright-lsp, and a TypeScript project with typescript-lsp. All three are official language server (LSP) plugins for Claude Code. The matches come from the codebase-to-plugin quick reference used by the claude-automation-recommender skill, which is part of the claude-code-setup plugin in anthropics/claude-plugins-official.